# How to Get a Clickable Syllabus Map from Claude

These steps produce a graph of a course's topics in a Claude chat, showing which topics are prerequisites for which. The workflow can be tried on web or desktop at claude.ai.

**1. Attach the working syllabus.** The syllabus is the one required piece of context. A PDF of a previous syllabus works, and it does not need to be elaborate: a list of topics with week numbers is enough.

**2. Name the textbook, if there is one.** Telling Claude which book the course is taught from sharpens its guidance on alternative ways to order the topics.

**3. Ask for the dependencies, the flexibility and the click behavior.** This example prompt covers all three for a macroeconomics course:

```text
I'm building a 15-week Intro to Macro syllabus and I keep second-guessing the order. Can you map out which topics actually depend on which — like, what do they need to get first before the later stuff makes sense? I want to see where I have flexibility and where the sequence is locked. If I click a topic, tell me if there's another common way to order it.
```

**4. Click through the topics.** Claude draws the course as a graph, and selecting any topic opens a panel. The panel lists what comes before that topic, what the topic unlocks, and how the major textbooks treat the same spot in the sequence. For macroeconomics, those texts include Mankiw and Blanchard. Opening AD-AS equilibrium, for instance, shows its prerequisites and how those two books sequence it. Working through the panels gives a second opinion on each ordering choice in the course.